Tomás, an admin at a nonprofit, is adding a second token server for Claude and is told that its address is taken. Looking back, he finds that a colleague typed this new server's identifier into an older server's setup by accident.

The message, in Claude Tag's **Connect an authorization server** dialog on the **Federated agent access** page, reads "That address is already a connected authorization server's audience. Enter this server's own issuer URL." Two servers can't share an audience, the value naming which server a token is for.

The usual fix is to enter the issuer identifier that the new server publishes in the **Issuer URL** field. Tomás's case is the other one: the older server holds that identifier by mistake. He removes the older server and connects it again, entering its own issuer URL instead of its old audience. These changes need an organization Owner or an admin with full Claude Tag management permission.